Helen, a fund controller, is cautious by habit. A colleague has pulled a distribution figure by prompt and wants to send it to an investor, and Helen asks how anyone can confirm that the number is right.

The figure came through the AngelList plugin for Claude, which is built on AngelList MCP. AngelList's Claude marketplace listing claims that every answer from AngelList MCP comes with a path back to where it came from. The user can ask for the underlying document and check it independently; the listing's phrase is "ask for the underlying document to verify on your terms."

Helen's check is therefore one more prompt. Her colleague requests the document behind the distribution figure, and Helen compares it with the answer before the message goes out.